A fleet maintenance assistant on Claude Opus 5.5 is moving from the Claude API to Vertex. It turns diagnostic tools on and off during a chat and currently sends full tool definitions when it does so. The developer needs to know what carries over.

This ability is mid-conversation tool changes (beta), and it requires one of two beta headers:

| Header | How tools are named |
|---|---|
| `inline-tools-2026-09-15` | By value or by reference |
| `mid-conversation-tool-changes-2026-07-01` | By reference only |

By value means a `tool_addition` block carries the full definition. By reference means it names, with a `tool_reference`, a tool already declared in `tools[]`.

On Bedrock Mantle and Vertex, `mid-conversation-tool-changes-2026-07-01` is the only header available. The migrated app must therefore switch headers, declare every diagnostic tool in `tools[]` up front (with `"defer_loading": True` for those that start hidden), and add them by reference.